**Q: I'm an Owner and I've already switched on cloud sessions under the unified HIPAA configuration. Where is the toggle for Code Review? Our team is asking about ultrareview too.**

There is no toggle to find. In a Claude Enterprise organization with the unified HIPAA configuration applied, four Claude Code features remain unavailable: `/big-bets`, Code Review, ultrareview, and self-hosted environments. Enabling **Cloud sessions** doesn't bring them back, and no setting turns any of them on.

That sets them apart from features that are merely off until an Owner acts. Cloud sessions, cloud scheduled tasks, and Remote Control can each be enabled by an Owner once the unified configuration is applied, while these four cannot.